**At which level does each tracing key go in a Python client's settings?**

Nesting is easy to get wrong when configuring OpenTelemetry on an Anthropic Python SDK client. The mode that records prompts and responses lives one level down, as `content_mode` under `traces`. The provider and the conversation ID are outer keys, `tracer_provider` and `conversation_id`. With `provider` as your `TracerProvider` instance:

```python
client = Anthropic(
    open_telemetry={"tracer_provider": provider, "traces": {"content_mode": "content"}}
)
```

The dict is the value of the `open_telemetry` argument, which also takes `False` to disable spans. Supplying it means that all `ANTHROPIC_OPEN_TELEMETRY*` variables are overridden.